**Anthropic's servers or mine: who hosts what?**

*Terse version, please. For Claude Managed Agents, which components does Anthropic run and which land on my side?*

Anthropic's servers hold four things in Claude Managed Agents (beta): the agent loop, the `web_search` tool, the `web_fetch` tool, and the session history, which remains there until you delete the session.

Custom tools are on your side. They run in your own application, so your code is what limits them, along with the tool's permission policy if your code acts on each call's outcome.

A third location completes the picture. The `bash` tool and the file tools run in the sandbox, which in a cloud environment is an isolated Linux container given to each session.